# Field notes: Go is the odd one among the language registries

While testing six languages in a Claude Managed Agents (beta) cloud environment, we used `limited` networking with `allow_package_managers` set to `true`. That flag added these registries to the sandbox's reach:

| Language | Hosts |
| --- | --- |
| Go | `proxy.golang.org`, `sum.golang.org` |
| Node.js | `registry.npmjs.org`, `registry.yarnpkg.com`, `nodejs.org` |
| PHP | `packagist.org`, `repo.packagist.org` |
| Python | `pypi.org`, `files.pythonhosted.org` |
| Ruby | `rubygems.org`, `index.rubygems.org` |
| Rust | `crates.io`, `index.crates.io`, `static.crates.io`, `static.rust-lang.org` |

Anthropic can change this list. An agent that processes untrusted input is also exposed through it, because a successful prompt injection could use an allowed host to move files out of the sandbox.

**Go's services are restricted.** They accept only some `GET` and `HEAD` requests. Adding `proxy.golang.org`, `goproxy.io` or `go.dev` to `allowed_hosts` does not lift that limit.

**Go's coverage depends on the module's host.** The proxy and checksum service fully serve most modules from well-known public hosts such as `github.com`, `golang.org` and `k8s.io`. Anthropic keeps that second list, and `allowed_hosts` can't extend it.

**A cached version needs one command.** Our test module came from `go.example.com`, outside the well-known hosts, at a version the proxy had already cached. Only the checksum lookup failed. No host entry and no `GOPRIVATE` setting were required; the agent ran:

```bash
go env -w GONOSUMDB=go.example.com
```

This setting disables verification against `sum.golang.org` for that host, so it is appropriate only for a host you trust. In a session that also sets `GOPRIVATE`, every host named there has to appear in `GONOSUMDB` as well.